The developer of a chat widget for a bicycle shop wants short answers about opening hours and tries to switch off Claude's reasoning step. On Claude Sonnet 5.6 the request fails with a 400, and lowering the effort setting, which governs reasoning depth, changes nothing.

Thinking is always on for Claude Opus 5.6, Claude Sonnet 5.6 and Claude Opus 5.5. In the Claude Java SDK, `ThinkingConfigDisabled` returns a 400 on these three models at every effort level, and a thinking budget (`ThinkingConfigEnabled` with `budgetTokens`) is rejected the same way.

The fix is to remove the `.thinking(...)` call. Leaving it out is equivalent to sending `ThinkingConfigAdaptive`, the mode in which Claude chooses when and how much to think. Depth is then steered with effort on the `MessageCreateParams` builder:

```java
.outputConfig(OutputConfig.builder()
    .effort(OutputConfig.Effort.LOW)
    .build())
```